The owner of a bicycle repair shop, Tomasz, dislikes how the consent notice on his site looks. It sits in an awkward spot and its colors clash with the shop's green branding. He also expects to add an online booking tool next month and wonders whether his legal pages will be stuck as first written.

The iubenda plugin for Claude addresses both concerns. It lets users configure a cookie consent banner, the notice that collects cookie consent from visitors, in plain language. Three aspects can be configured: position, colors and consent behavior. Tomasz can tell Claude in ordinary words where he wants the banner and which colors it should use. The plugin also lets users update their documents whenever their site changes, so he can come back to Claude and revise them once the booking tool is live.